A developer of a personal reading-list app inspects the token response after a Claude login and finds an ID token, but nothing that would let her server get another one later. Her request asks for `openid email`.

What she is missing is a refresh token, which lets an app get a new ID token without sending the user back to Claude. In Sign in with Claude (beta), requesting one takes a setting and a scope:

1. Turn on **Offline access** on the app's **Permissions** tab.
2. Add `offline_access` to `scope` in Step 1, the authorization request.

```python
"scope": "openid email offline_access",
```

Readers will see a change on the approval page, which now asks them to let the app keep this access without signing in again. The Step 3 token response then adds a `refresh_token`.